The librarian in charge of a reference-desk agent would like Claude to look things up in memory without having any tool that changes it. Her developer, Anika, prefers to switch everything off and then allow a short list.

The Anthropic Terraform provider permits this in the `anthropic_beta_bedrock_agent` resource, a Managed Agents agent on Amazon Bedrock. An entry in `tools.memory_toolset_20261030.configs` names one memory tool and can optionally set two things. `enabled` is a Boolean for whether the tool is enabled and available to Claude. `permission_policy` is the permission policy for that tool. Each overrides the memory toolset's `default_config` setting, so an entry can re-enable a tool that the default disables.

```terraform
tools = [{
  memory_toolset_20261030 = {
    default_config = { enabled = false }
    configs = [
      { name = "memory_list", enabled = true },
      { name = "memory_read", enabled = true },
      { name = "memory_search", enabled = true, permission_policy = { always_allow = {} } }
    ]
  }
}]
```